**Control methods on the TypeScript `Query` object**

`interrupt()`, `rewindFiles()`, `streamInput()`, `stopTask()`, `backgroundTasks()` and `close()` are control methods on `Query`, the object that `query()` returns in the TypeScript Agent SDK. `interrupt()` is available only in streaming input mode. `rewindFiles()` requires `enableFileCheckpointing: true`, and `{ dryRun: true }` previews its changes. `backgroundTasks()` resolves to a boolean. `close()` returns `void`, with no Promise.

```typescript
interrupt(): Promise<SDKControlInterruptResponse | undefined>;
rewindFiles(userMessageId: string, options?: { dryRun?: boolean }): Promise<RewindFilesResult>;
streamInput(stream: AsyncIterable<SDKUserMessage>): Promise<void>;
stopTask(taskId: string): Promise<void>;
backgroundTasks(toolUseId?: string): Promise<boolean>;
close(): void;
```